**Reference: deletes and file loss in Claude Code 2.1.359**

Four entries in the Claude Code 2.1.359 release (January 5, 2027) dealt with risky shell commands. Each applies to a different platform or way of running Claude Code.

**Linux and WSL, SMB mounts.** Bash commands began skipping the file diff on SMB (`cifs`) mounts. On those mounts the diff could make `mv` or `git gc` fail and lose files. Setting `bashEditDiffEnabled` to true keeps the diff.

**Windows, PowerShell.** The delete check grew stricter. It began blocking `Remove-Item` on `$HOME`, on `$env:USERPROFILE`, and on the variables for system folders as well.

**Auto mode, deletes.** Here the change ran the other way. More deletes that auto mode once refused, such as `ssh host "cd dir; rm -rf $DIR/*"`, became cases that it decides. Self-hosted runners can keep the refusal: add a deny rule for any one Bash command, for instance `Bash(shutdown:*)`, to the managed settings in effect on the runner. Those are the server-managed settings when sessions receive them, and the runner's `managed-settings.json` when they don't.

**Auto mode, SDK apps and the GitHub Action.** A Bash command containing syntax such as `$` or `~` is now checked and can be refused, even when an allow rule matches it. The exception is an exact rule for the whole command, which still skips the check.